Kenji leaves a long refactoring job running unattended with `claude -p`. His status page shows only "waiting", and he wants it to say when work can resume if the job has hit a usage cap.

The `system/api_retry` event, which Claude Code emits in `stream-json` output before retrying a failed API request, can include an optional `usage_limit` object. It is present only while the retry waits for a usage limit to reset and `CLAUDE_CODE_RETRY_WATCHDOG` is set. It requires Claude Code v2.1.348 or later.

Within the object, `resets_at` is the reset time in Unix seconds. The optional `rate_limit_type` names the limit, such as `seven_day`.

```bash
jq 'select(.type == "system" and .subtype == "api_retry" and .usage_limit != null) | .usage_limit.resets_at'
```

Kenji's page can convert `resets_at` to a local time, and it should cope with `rate_limit_type` being absent.